**Targeting a branch or tag for a Claude Code plugin or marketplace**

Pointing at a particular branch or tag of a git-based plugin or marketplace became possible in Claude Code on October 27, 2025, with version 2.0.28. The support covered both kinds of git reference and both plugins and marketplaces. It relied on fragment syntax, which appends the reference to the repository after a hash sign, as in `owner/repo#branch`.